**Validating an external key from Rust (beta)**

Running validation on an organization's external key is a separate action with its own endpoint, `POST /v1/organizations/external_keys/{external_key_id}/validate`. Code written with the Anthropic Rust SDK receives an `ExternalKeyValidateResponse` after awaiting that request. To send it, pass an `ExternalKeyValidateParams` to the `validate` method, reached in the beta namespace through `client.beta().organization().external_keys()`.

```text
accessor:  client.beta().organization().external_keys()
method:    validate(ExternalKeyValidateParams)
returns:   ExternalKeyValidateResponse
```